**What exact warning should I expect when clearing while comments have failed to load?**

Normally the confirmation on the Security posture page in claude.ai adds this sentence: "Clearing also deletes any comment that couldn't be loaded."

You won't see it in one case, which needs all of these conditions: the attestation's value is Accepted risk or Failed, it is on an automatic control, and a note says it is not in effect because the control's check passes. That confirmation is the same whichever refusal message you got. It says that any comment saved with the attestation will be deleted and that clearing cannot be undone. For an accepted risk, it uses "reason" in place of "comment."

Either way, clearing isn't advised while a comment can't be loaded. Reload the page instead.